**Changing only `default_config.permission_policy` on Amazon Bedrock**

The `default_config.permission_policy` field sets a toolset's permission policy, but changing it doesn't alter per-tool `configs` entries that you read and send back. In Claude Managed Agents on Amazon Bedrock (beta), such an entry keeps its policy, and an entry's policy overrides the toolset's. If an entry shows `auto`, under which a call can run without approval, it still has `auto` after an update that resends it and changes only this fragment:

```json
{"default_config": {"permission_policy": {"type": "always_ask"}}}
```